The advisor tool on the Claude API is a beta feature, which affects how C# code reaches it. In the Anthropic C# SDK, the non-beta `client.Messages.*` path is the wrong place for it. Calls go to `client.Beta.Messages.*` and are built from `Anthropic.Models.Beta.Messages` types. The class to write when declaring the tool has a `Beta` prefix and the suffix 20260301: `BetaAdvisorTool20260301`.